While ticking off a checklist, an editor named Tobias looks for the exhibits that compare a company with its rivals. He also cannot tell where a dashboard of operating figures is supposed to be filed.

The required chart list in Task 4 of the initiating-coverage skill, in Anthropic's financial-services repository, settles both points. The Competitive & Market group holds two charts: chart_17 Market Share Breakdown and chart_18 Competitive Benchmarking. The Scenario Analysis group holds a single chart, chart_13 Operating Metrics Dashboard. The grouping can surprise a reader, because chart_14 Scenario Comparison (Bull/Base/Bear) is listed under Financial Performance rather than Scenario Analysis. Charts 17 and 18 draw on the competitive landscape from Task 1, and chart 13 draws on operating metrics from Task 2.